**Editing an essay with Claude: paragraph by paragraph or all at once?**

I've edited professionally for years and my habit is to work one paragraph at a time. Does that habit suit Claude, given that my plan has usage limits?

**Answer:** It isn't the efficient approach. When you ask Claude to edit writing in the Claude apps, send the entire text in one message rather than breaking it up. Each fragment sent separately is another message drawn from your plan's allocation. Paste the full essay and put your editing instructions with it, including the requirements and the target audience, so that Claude has what it needs without follow-up questions.